The lighthouse-tour booking site already has Go code that tries to launch a Claude helper in one step, handing over a prompt and hoping a run begins. Claude Managed Agents works in two steps instead. An agent is a persistent object that holds the model, system prompt and tools, and a session is a run that refers to an agent that already exists. A session cannot start without one, so the Go program begins with `client.Beta.Agents.New()`:

```go
agent, err := client.Beta.Agents.New(ctx, anthropic.BetaAgentNewParams{
    Name: "Tour Helper",
    Model: anthropic.BetaManagedAgentsModelConfigParams{
        ID: "claude-opus-5-6",
    },
    System: anthropic.String("You help visitors book lighthouse tours."),
})
if err != nil {
    panic(err)
}
```

The parameters for `client.Beta.Sessions.New` then point at that agent by ID:

```go
Agent: anthropic.BetaSessionNewParamsAgentUnion{OfString: anthropic.String(agent.ID)},
```

In production, the creation call runs during setup, and every session reuses the stored ID.